A weather analytics firm has a script that its agent runs inside the sandbox to download readings from a partner. The original author capitalized the address for readability, as `Data.Example.com`. The download worked for months, then started being refused after the firm upgraded to self-hosted Claude Managed Agents 0.20.0.

The firm's sandbox traffic leaves through the egress gateway. On 0.20.0, sandbox code that uses this gateway should write hostnames in lowercase, or its requests can be refused. Changing the address to `data.example.com` meets the rule.

Any deployment whose sandbox code uses the egress gateway can avoid the symptom by searching its scripts and configuration for hostnames that contain capital letters and lowercasing them before the maintenance window.